A reporter at a local paper in England is working on two stories: the inspection scores of restaurants on the high street, and a bill that the town's representative has been asked about. He would like one place to look for both. Twinkle Hub, a service in the Claude marketplace that makes official open data queryable, covers four things for the United Kingdom: parliamentary bills, members, food hygiene ratings and the national data catalogue. The food hygiene ratings suit the restaurant story, while the bills and members data suit the political one. The national data catalogue is the fourth item he could query. Twinkle Hub's listing says every response states its source and licence, which tells him where each result originated.